**`tool_reference` blocks need a final first result**

`tool_reference` blocks can't appear in a running result or a late result, the two kinds of `tool_result` block that async tools on the Claude API use to mark a slow custom tool call as running and to deliver its output afterward. Apart from this one rule, those results follow the same `content` rules as any `tool_result` block. A tool that returns `tool_reference` blocks sends them in one final result, as the call's first result, once the tool has finished.